Marcus studies for nursing exams on a free Claude account and keeps reaching his limit sooner than he expects. Lately he has been asking for current news and pasting links to long articles for summaries. Two features are involved. Web search lets supported models such as Haiku 5.5 search the internet, and web fetch retrieves the content of a page from a URL when web search is on. Usage of both counts toward a user's usage limits. On free accounts those limits reset every five hours, and summarizing a 10,000-word article uses substantially more of the context window than a regular search query. To conserve capacity, Marcus clicks the "+" button and then "Web search" so the checkmark disappears when he needs no current information. The new Claude experience has no web search toggle.